**Fable and Mythos with slow tools**

*Moving an agent from `claude-opus-5-6` to `claude-fable-5-1`. Do I lose the ability to answer a tool call with "running"?*

You keep it. Async tools on the Messages API, where a custom tool's call gets a `tool_result` with `status: "running"` and a final result later, are supported on `claude-fable-5-1`. The other Fable models that support them are `claude-fable-5` and `claude-fable-5-2`. In the Mythos family, `claude-mythos-5`, `claude-mythos-5-1` and `claude-mythos-5-2` do as well. The general rule is Claude Opus 4.8 and newer. For a Fable or Mythos model released after these, read `capabilities.async_tools.supported` from the Models API on the Claude API before you send a request.